To keep things tidy, a developer on a greenhouse-monitoring assistant reads `data.session_id` at the top of the handler, before checking what kind of Claude Managed Agents notification came in. Now the team also wants its on-call engineer alerted when a vault credential fails to refresh.

In a Managed Agents webhook, the ID field to read depends on the event type. For `session.status_idled` it is `data.session_id`, and for `vault_credential.refresh_failed` it is `data.vault_credential_id`. The handler should switch on `data.type` first and read the matching field inside each branch. With the Python SDK, after `client.beta.webhooks.unwrap()` returns `event`:

```python
data = event.data
match data.type:
    case "session.status_idled":
        session = client.beta.sessions.retrieve(data.session_id)
        notify_user(session)
    case "vault_credential.refresh_failed":
        alert_oncall(data.vault_credential_id)
```

`notify_user` and `alert_oncall` are application functions. The generic `data.id` field is deprecated, and the endpoint has to be subscribed to both event types to receive them.